**Sketching a script for Claude Managed Agents: I have my prompt and model chosen, so can `/v1/sessions` be the only endpoint I call?**

It can't stand alone, because a session needs an agent that already exists. Every Claude Managed Agents flow begins with this call:

```
POST /v1/agents
```

That request creates the agent, the persisted and versioned object on which `model`, `system` and `tools` are set. Only afterwards can you create a session at `/v1/sessions`. The session refers to the pre-created agent by its ID, and it also takes an environment (the template for container provisioning) and the initial instructions. Your script therefore needs an agent ID in hand before it attempts to start a session.